**Worked example: taking one prompt through Anthropic's prompt improver**

Suppose a developer has a hand-written prompt that sorts product reviews by topic. It contains two typos and three examples, each laid out differently. This walkthrough follows the prompt improver as Anthropic described it on October 14, 2024, when the tool arrived in the Anthropic Console.

On the first pass, Claude revises the prompt in five ways. Rewriting clarifies the structure and corrects small spelling or grammar slips such as the typos. Example standardization converts the three examples to a consistent XML format for clarity and processing. The chain-of-thought method inserts a dedicated section for working through the problem systematically before answering, which is meant to improve accuracy and reliability. Example enrichment gives the existing examples chain-of-thought reasoning in line with the new structure. Prefill addition prefills the Assistant message to steer Claude's actions and enforce the output format.

Next the developer opens the prompt evaluator, which tests prompts under various scenarios. They fill in the optional "ideal output" column in the Evaluations tab, a column that helps them score each model output consistently on a 5-point scale.

Some outputs still score poorly, so the developer tells Claude in the improver what works and what does not, then tests again. This cycle can continue until they are satisfied. Finally, because their application expects JSON, they ask for JSON-formatted outputs in place of XML-formatted ones. The improver handles arbitrary requests of this kind by modifying both the prompt and its examples.